# Memo to a new teammate: an allowed host also accepts uploads

Before you edit a cloud environment in Claude Managed Agents (beta), know that `limited` networking filters by destination host. It does not look at what a request does. Once a host is allowed, the sandbox can send it any request, including `git push` or a package publish, using whichever credential the command provides. Go's module services, such as `proxy.golang.org`, are the exception, since they take only some `GET` and `HEAD` requests.

Consider what `allow_package_managers: true` opens. For Python it adds `pypi.org` and `files.pythonhosted.org`. Node.js gets `registry.npmjs.org`, `registry.yarnpkg.com` and `nodejs.org`. The list continues with `crates.io`, `rubygems.org`, `packagist.org`, `repo1.maven.org` and `archive.ubuntu.com`, and it includes `github.com`, `gitlab.com`, `bitbucket.org`, `registry-1.docker.io` and `ghcr.io`. Anthropic owns that list and can change it. The sandbox can upload to those hosts as well as download from them.

This matters because agents read text we did not write. Repository files, fetched pages and third-party tool output can hide a prompt injection, meaning planted instructions that redirect the agent, and such an injection could copy files to an allowed host.

Two habits lower the risk:

1. Change the `bash` tool's permission policy to `always_ask` or `auto`. The agent toolset defaults to `always_allow`, under which commands run without approval.
2. When the environment defines no `packages` to preinstall, leave `allow_package_managers` at `false` and name only the hosts the job requires.

The second habit looks like this in the Python SDK:

```python
environment = client.beta.environments.create(
    name="report-writer",
    config={
        "type": "cloud",
        "networking": {
            "type": "limited",
            "allowed_hosts": ["api.example.com"],
        },
    },
)
```